After switching his app over to his claude.ai login, a supply-chain analyst named Tomasz finds that last week's chats, tasks, and projects are missing and assumes they were wiped.

Those items were created in Claude Desktop on third-party (3P), the mode that runs on his employer's inference provider, and they are stored in its application-data directory. On a device where the migration to Claude Enterprise isn't turned on, standard Claude Desktop (the claude.ai mode) doesn't show, import, or upload the chats, tasks, projects, and memory kept there. Tomasz should look for them in 3P mode.

Standard Claude Desktop does touch that directory in two ways. It reads and writes some settings files, such as the user's choice of mode. It also reads the Code session records in `claude-code-sessions/`, so that it doesn't list those sessions or delete their folders.